**`openTelemetry:` on the Anthropic PHP client: array or boolean?**

*I've seen both `openTelemetry: [...]` and `openTelemetry: false` in our codebase. Is one of them a typo?*

Neither is a mistake. In the Anthropic PHP SDK, the `openTelemetry` named argument of the `Anthropic\Client` constructor takes two forms. An options array configures OpenTelemetry tracing for the client through keys such as `tracerProvider` and `traces`. The value `false` turns spans off for that client.

```php
use Anthropic\Client;

$client = new Client(
    openTelemetry: ['tracerProvider' => $tracerProvider, 'traces' => ['contentMode' => 'content']],
);

$quietClient = new Client(openTelemetry: false);
```

Here `$client` uses the given tracer provider and records content, while `$quietClient` produces no spans for its Claude API calls. The setting belongs to the client it was passed to, so the two can live in one application.